**A colleague pasted a link to our upgraded project. Which part of it is the ID for tagging?**

Take the text that follows `/project/` and stop at the question mark, if there is one. For a claude.ai project in the new projects experience, where the project is one ongoing conversation in which Claude coordinates related work, that text is the project ID and it starts with `chan_`. Anyone who can open the project can copy it this way.

Since yours was upgraded from a classic project, check which ID your records hold. The upgraded project has its own ID, separate from the classic project's `claude_proj_` ID, and new work runs in the upgraded project. Use the `chan_` ID in Claude Enterprise project tag requests (Admin API, beta) when you mean that new work.